**Q: How do I get Anthropic's app into my Entra tenant for the Azure Key Vault CMEK setup? The create command told me it "already exists."**

For Claude customer-managed encryption keys (CMEK), you create a service principal for Anthropic's application, `anthropic-cmek-client-us`, from its client ID:

```bash
az ad sp create --id 8635ae1a-3e5d-44e8-a4ed-e0f614466f87
```

On success, copy the `id` field from the output. An "already exists" error doesn't block you, because the service principal is already there. Retrieve the `id` with this command instead:

```bash
az ad sp show --id 8635ae1a-3e5d-44e8-a4ed-e0f614466f87 --query id -o tsv
```

Keep that `id`. In the Azure CLI flow, you pass it as `--assignee-object-id` when you assign the service principal its role on your key.